**My understanding is that a Claude Tag Bundle list over 1,000 entries is frozen for API callers. Ours has 1,240 from claude.ai. True?**

It isn't frozen. A repository list filled in claude.ai can run past 1,000 entries, and the Claude Tag API, a beta for Claude Enterprise organizations, still lets you read that list, send it back, and remove entries from it. The restriction concerns additions only. To add an entry, the same Update Bundle Repositories request has to bring the list down to 1,000. With 1,240 entries and one new repository, you would drop at least 241 existing entries in that request. Otherwise the add fails with `400` and `repository_limit_exceeded`.